A platform engineer, Wei, copied a token dashboard from another team. In his environment the usage events arrive, but their fields are empty.

Claude for M365 emits the counter `office_agent.token.usage` as a span event to custom OpenTelemetry collectors, which Claude Enterprise organizations and direct-provider deployments can configure. It appears on each `agent.stream` span (a model call of the main conversation) whose call completes, once for each token type with a nonzero count. Its attributes are `token_usage.type` (`input`, `output`, `cacheRead` or `cacheCreation`), `token_usage.model` and `token_usage.token_count`.

Wei's collector receives only some content categories, as an administrator-managed settings document can arrange, and such a collector gets the event without its attributes. The same counts are on the `agent.stream` span itself as `input_tokens`, `output_tokens`, `cache_read_tokens` and `cache_creation_tokens`, so he can point the dashboard there. The two cache attributes are omitted when the provider does not return them.